# Decision guide: can this customer use Linked billing?

Linked billing is a beta feature of Claude Platform OAuth on the Claude API. A customer links their Claude organization to your OAuth app, and you can then have Anthropic bill that organization for the Claude usage in your product. Requests that send `billing_policy` need the `user-profiles-billing-2026-10-01` beta header. Ask these questions before you offer it.

**How does the customer pay for API usage?** Their organization must pay Anthropic directly, with prepaid credits or invoiced billing. Two kinds of organization are excluded, and they fail at different points:

| Customer organization | Result |
| --- | --- |
| Prepaid credits or invoiced billing with Anthropic | Eligible |
| Claude subscription only, with no Claude API access of its own | Can't link your app |
| Billed through the AWS, Google Cloud, or Azure marketplace | Refused when linking, or on every request that you bill to it |

Because a marketplace-billed organization may get through the linking step, a finished link is no evidence that you can bill it.

**Which endpoints carry the workload?** The Messages API (`/v1/messages`) can bill a customer, unless the request uses billable code execution. OpenAI SDK compatibility (`/v1/chat/completions`) can as well. Message Batches and Claude Managed Agents can't. Anthropic support takes requests for other endpoints.

**What coverage does the usage require?** When the customer needs HIPAA, FERPA, or customer-managed encryption key coverage for this usage, don't offer Linked billing.

If the obstacle is the customer's payment method or the endpoint, you can still serve those requests by paying for them yourself: set `bill_to` to `self` or omit `billing_policy`. That option isn't available if Anthropic has limited your organization to billing customers.